**What happens to reasoning that the next model can't read?**

It is dropped. When a Claude API request holds thinking blocks that the answering model is unable to read, the call proceeds without an error and those blocks aren't billed. This applies after a refusal, because no permitted fallback model can read the thinking of the model that declined, and its answer therefore lacks that reasoning. Developers who use server-side or client-side fallback don't need to manage the blocks themselves.